**Decision guide: summary indexed documents or fine-tuning for legal work with Claude?**

Two advanced techniques can improve a legal summarization system built on Claude, and they address different problems.

| Your problem | Technique to consider |
|---|---|
| Finding the relevant documents in a large collection | Summary indexed documents |
| Getting summaries that match your legal needs and standards | Fine-tuning |

**Is the difficulty in search?** LLM search over a collection normally relies on retrieval-augmented generation (RAG), in which relevant material is retrieved for the model to use. If your documents are large, or if exact retrieval is crucial, basic RAG might not be enough. Consider summary indexed documents in that case. It is an advanced RAG approach in which Claude summarizes each document and then ranks the summaries by relevance to the query. Compared with traditional RAG methods, the ranking is more efficient and needs less context.

**Is the difficulty in the summaries themselves?** Fine-tuning targets Claude's ability to generate them. Claude is trained on a custom dataset that reflects your legal summarization needs, and through that training it adapts to your use case.

Two points affect planning before you choose fine-tuning:

- **Platform.** Amazon Bedrock is currently the only place where fine-tuning Claude is available.
- **Ongoing effort.** Fine-tuning is not done once and finished. You can keep adding examples of cases where Claude underperformed, and over time that loop yields a model highly specialized for your legal summarization tasks.